Mei-Ling is building an internal status page for a game studio. She wants one row per endpoint that receives the studio's Anthropic traces, and she needs to know which columns she can fill from Terraform.

The Anthropic Terraform provider's `anthropic_telemetry_destinations` data source returns these endpoints, called telemetry destinations, in `items`. Each item has ten read-only attributes:

- `id`, the unique `tdst_...` ID
- `created_at` and `updated_at`
- `display_name`, a human-readable name
- `endpoint_url`, the base URL of the OTLP/HTTP endpoint
- `header_names`, the names of registered request headers
- `state`, whether it receives deliveries
- `traces`, its settings for the traces it receives
- `delivery_health`, its most recent delivery results
- `workspaces`, which of the organization's workspaces it covers

Because `display_name` is null when none was set, Mei-Ling labels unnamed rows with `id` instead.